Late in a debugging session, a developer looks inside a sandbox she built on NVIDIA OpenShell 0.1.2 and finds that two guide files she expected are missing. She had understood that OpenShell puts them in place without help, so she suspects her own setup.

The `openshell-policy` quickstart in Anthropic's claude-quickstarts repository, under `managed-agents/self-hosted-sandboxes/`, explains the gap. The files are OpenShell's policy advisor guide, and OpenShell's supervisor does install them itself at `/etc/openshell/skills/`. Under the OpenShell 0.1.2 docker driver, however, the workload runs non-root with no capabilities and cannot be written to. The files therefore never arrive.

The quickstart ties this to the 0.1.2 docker driver and points to its `ISSUES.md` for it. Its own workaround is to have the sandbox image copy the two files to `/etc/openshell/skills/`.